Who runs the tool after Claude asks for it? A Java application built on the Anthropic Java SDK can keep that job or delegate it. Keeping it means writing the loop by hand, so that the application's own code calls every requested tool and controls how execution happens. If no such control is required, the SDK can both run the tools and send the results back to Claude. The part of the SDK that does this is called the tool runner.